Resolving customer complaints and protecting user data and systems from intrusion or compromise are both legitimate interests that Anthropic names, and it pairs each with legal obligation as a second basis. On those two grounds, the company may use information from research study, survey, or interview participants to look into and settle disputes and security issues. That information is Study Participation Data under the Supplemental Anthropic Interviewer Privacy Policy.